**Q: Code or specs: what should a coding agent output, according to Datadog?**

It depends on what is being built. The Datadog team, drawing on its work with Claude Code and its Temper kernel, recommends that agents emit specifications, not code, for control logic, and proof carrying for arbitrary code. Control logic here covers things like state, policies around mutation and lifecycle transitions. The team also says to put compilation and proof outside the large language model (LLM). The spec is handed to a deterministic kernel so that, in the team's words, "the artifact that gets verified is the artifact that runs." At Datadog, Temper is that kernel.